When Claude enforces a user's brand voice, every data point, product name and metric should come from that user's real brand guidelines and context, not from sample text. That instruction exists because the sample emails, proposal and post that the skill supplies describe an invented B2B SaaS company. It appears at the top of before-after-examples.md, a reference file of the brand-voice-enforcement skill in Tribe AI's Brand Voice plugin for Claude Cowork.